An operations engineer named Yusuf notices that some answers from his company's market-research bot come back without web sources. He wants a dashboard that counts unsuccessful searches by reason, and he needs the full list of reasons to build it.

The Claude Messages API expresses a web search error inside the `web_search_tool_result` block: its `content` is then a `web_search_tool_result_error` object instead of an array of results. That object's `error_code` takes one of six values:

- `invalid_tool_input`
- `unavailable`
- `max_uses_exceeded`
- `too_many_requests`
- `query_too_long`
- `request_too_large`

Yusuf creates one counter per code and reads the value from blocks shaped like this:

```json
{
  "type": "web_search_tool_result",
  "tool_use_id": "srvtoolu_abc123",
  "content": {
    "type": "web_search_tool_result_error",
    "error_code": "max_uses_exceeded"
  }
}
```